How far do you want to switch off agent reviews in self-hosted Claude Managed Agents? If halting the checks is enough, click **More actions** in the console and choose **Turn off risk detection**. If the server itself should drop the feature as well, start by resuming the paused agents that you still need, since the console loses that ability later. Then edit the settings file and apply the change. The value to set is `serve: false` under `risk_detection`.